# How to Turn Off Thumbs Up/Down Feedback in Claude Team, Enterprise and the Workbench

Anthropic's commercial products offer a thumbs up / thumbs down button for giving feedback. Pressing it sends more than a rating. Anthropic keeps the whole related conversation in its secured back-end for up to 5 years, and the stored record covers any content in the conversation along with custom styles, conversation preferences and model settings. An organization can disable feedback, and the control is in a different place, with a different required role, depending on the product.

## On a Claude Team or Enterprise plan

Required role: Primary Owner or Owner.

1. Open **Organization settings**.
2. Go to **Data and Privacy**.
3. Use the **Rate chats** setting to disable feedback.

With this change, members of the organization can no longer submit feedback to Anthropic through the thumbs up / down button.

## In the Workbench

Required role: Org Admin. The page is available only to Org Admins.

1. Open **Settings**.
2. Go to **Privacy**.
3. Disable feedback there.

## Quick reference

| Where | Path | Who can change it |
|---|---|---|
| Claude Team or Enterprise plan | Organization settings > Data and Privacy > Rate chats | Primary Owner or Owner |
| Workbench | Settings -> Privacy | Org Admins only |

A person who lacks the listed role needs to ask someone who holds it to make the change.